An IT specialist at a school district, Demarcus, knows which Claude chat produced a set of worksheets and has that chat's id. He wants to download the worksheets by script, but he cannot see where the identifier of each file comes from.

With the Compliance API, the identifiers come from the chat's messages. Demarcus first calls:

```
GET /v1/compliance/apps/chats/{claude_chat_id}/messages
```

In that response, he reads the field `chat_messages[].generated_files[].id`, looping over the chat messages and then over each message's generated files. Every such value is a `claude_gen_file_id`. He passes each one to the download endpoint:

```
GET /v1/compliance/apps/chats/generated-files/{claude_gen_file_id}/content
```

The second call returns the binary content of one file that the assistant created via tool use, so he repeats it once for every id he collected.